The self-improvement loop in the Claude Cookbook's Text to SQL guide (September 23, 2024), which asks Claude to rewrite failing SQL, retries only when executing the query raises an exception. Any query that runs without error is accepted and returned at once. The guide cautions that a SQL query might be written correctly and still not give the right answer, a case that this Python check lets through:

```python
success, result, feedback = execute_sql_with_feedback(sql)
if success:
    print("SQL executed successfully!")
    return sql, result
```